**Q: Our scanner reports far more vulnerable dependencies than we can patch, and every update risks breaking something. How do we decide what to fix?**

A: Anthropic's "Zero Trust for AI Agents" guide recommends narrowing the work with reachability analysis. That means evaluating the reachability of the vulnerable code, so you remediate the smallest set that actually matters.

For the worry about breakage, the guide says to combine reachability analysis with continuous delivery pipelines that run regression tests on updates. Those pipelines let you deploy patches quickly, with confidence that you haven't broken anything. The advice is part of the guide's phase on managing supply chain risks.